Two Claude models sharing a conversation may each have been given a different tool list or system prompt. Continuing with each model's last version is right for preserved thinking, though it leaves one failure open: a model that applies the prefix check (is the earlier conversation unchanged?) to blocks written by the other model. Provided that `adaptive` thinking is in use, which the setting requires, that model's requests handle the case by sending `prefix_mismatch_behavior` as `"drop_block"`.